**Q: I'm trying Claude's Linked billing with my second organization as a test customer, and approving involves a spending limit. Did I misconfigure something?**

No, that's expected. Until your app is live, the person who approves the link must also set a spend cap for your app. During that period, the approver signs in to Claude if needed, selects the organization to link, sets the cap, and approves. Let your test user know ahead of time that the cap is part of the process. That person needs the Admin or Billing role in the test customer's organization and must be on your app's **Test users** list. Linked billing is a Claude Platform beta feature.